**Q: A colleague's team sped up their Claude API product with caching, streaming and tighter limits. Since they've already proven those work, can we skip the testing?**

Their results describe their workload, and every workload differs. Caching, streaming and limits go through the same checks as any other latency change to a Claude API application, however standard they seem.

Before you call any of the three a win, it has to clear two checks on your own tasks. Your project's eval, which scores answer quality, must show that quality held. A timing measurement must show that the wait dropped. Your colleague's experience is a good reason to try these changes, but each is only a proposal for your app until it passes both.